`repository_limit_exceeded` is an HTTP 400 error code from Update Bundle Repositories, the beta Claude API endpoint that sets which GitHub repositories a Claude Tag Bundle grants Claude access to. It is returned when the update adds an entry and either the request or the Bundle would hold more than the limit. That limit is 1,000 distinct entries, and it is stated for each list: `repositories` (write access) and `read_only_repositories` (read-only access). The cap applies when the update adds an entry.